Anthropic's AI-native SDLC playbook (August 21, 2026) calls two or three parallel Claude Code sessions a sensible starting point for one engineer. Each parallel session is a full Claude Code instance working a separate task in its own git worktree. The playbook sets no fixed maximum. It says the practical ceiling is the number of streams one person can review properly, and so it advises adding sessions only while review is keeping up.